`multiagent` is an argument of a Claude Managed Agents agent in the Anthropic Terraform provider. Its value is an object with exactly one key, a dated type name:

```hcl
multiagent = { multiagent_20261001 = { ... } }
```

The `multiagent_20261001` type lets the agent hand work to subagents, start workflow runs, and consult an advisor model. Its three settings are `subagents`, `workflows`, and `advisor`, and they belong inside the `multiagent_20261001` object, where the `...` placeholder stands.